One embedding per chunk can carry both the raw content and a short summary of it when the two are concatenated before embedding. The Claude Cookbook's RAG (retrieval augmented generation) guide from July 2, 2024 takes this approach at Level 2, its summary-indexing stage. The heading goes first, the original text second and the Claude-written summary last, all in a single string. The Python code that does this sits in the `load_data(data_file)` method of the `SummaryIndexedVectorDB` class, which formats each item as follows:

```python
f"{item['chunk_heading']}\n\n{item['text']}\n\n{item['summary']}"
```